**What a stopped thread reports when left alone**

Leave a stopped thread without messages, and it becomes idle at the point where every script has either finished or needs an answer from you. That holds in Claude Managed Agents (beta) with async tools, apart from errors that come as a thread starts to run again. If the scripts are all gone, the idle event names the stop itself, with `retries_exhausted` and `budget_reached` as examples and `end_turn` possible after a refusal. If one of their calls is still waiting on you, the event carries `requires_action` instead.